The Plugins API is available to Claude Enterprise organizations only. That restriction covers Validate Plugin Marketplace Repository (`POST /v1/organizations/plugin_marketplaces/validate_repository`), the endpoint that checks whether a plugin marketplace in a public GitHub repository would synchronize into claude.ai. Claude Platform (Claude Console) organizations do not have the Plugins API, and neither do organizations that have HIPAA readiness enabled.